An office administrator depends on small automation scripts, and each new one seems to take her company's only developer days of effort. She wonders whether AI coding help has done well on this kind of scripting for anyone.

Classmethod, a Japanese cloud integrator, singled out Google Apps Script (GAS) automation as a strong area for Claude Code, an AI coding tool run from the command line. Anthropic's customer story reported a 96% reduction in Google Apps Script task processing time: tasks that previously consumed 24 hours were completed in 1 hour.

Classmethod's own comment concerned how correct the output was: "The implementation accuracy is particularly excellent in GAS." The story presented the result as an example of Claude Code understanding and generating code across frameworks and environments.